A customer success manager at a payroll company is running an effort to keep existing clients, yet her report template tracks only impressions. She wonders which numbers actually match her aim.

The campaign-plan skill in Anthropic's Marketing plugin names five objective types and pairs each with its measures:

- Awareness increases brand or product visibility, measured by reach, impressions, and share of voice.
- Consideration drives engagement and education, measured by content engagement, email signups, and webinar attendance.
- Conversion generates leads or sales, measured by signups, demos, purchases, and pipeline.
- Retention re-engages existing customers, measured by churn reduction, upsell, and NPS.
- Advocacy turns customers into promoters, measured by referrals, reviews, and UGC.

By this scheme her campaign is a retention campaign, so churn reduction, upsell, and NPS are its measures. Impressions belong to awareness.